**Our OpenAI Agents SDK code keeps conversations going in two ways: some flows re-send `result.to_input_list()`, and others use `conversation_id`. What does each turn into on the Claude Agent SDK?**

Each mode has a counterpart in the Python Claude Agent SDK.

| OpenAI Agents SDK mode | Durability | Claude Agent SDK equivalent |
|---|---|---|
| `result.to_input_list()` plus re-sending | Client holds history in memory | Reuse one open `ClaudeSDKClient` and call `.query()` again |
| `conversation_id` | Server-side, survives process restarts | `resume=session_id` |

The second mapping changes where the data is kept. OpenAI's `conversation_id` is managed on the server, while `resume=session_id` relies on a transcript written to local disk. That transcript survives restarts, but it does not follow you to another machine.